Requests reaching an MCP server under an unexpected credential, or carrying none at all, are a risk to watch for after a rollback of self-hosted Claude Managed Agents that included a restore. The sessions haven't stopped making calls, but the vault credential that got them OAuth access tokens through workload authorization grants, a beta feature, may be gone. A restore is able to remove that credential, whose type is `wag`.